Adding a repository or credential to a Claude Tag Bundle in claude.ai can alter what Claude can use in a channel, and Claude Tag read-only mode allows it. Organization owners and Claude Tag admins may create Bundles and change what they hold, including instructions, plugins, and domains; some other people get limited changes, and channel editors may change their channel's own Bundle. The mode therefore doesn't fully lock Bundle access for Claude Enterprise organizations using the beta Claude Tag API.